**knowledge-synthesis workflow: steps 4 to 6**

In the enterprise-search plugin of Anthropic's knowledge-work-plugins repository, the knowledge-synthesis skill ends its six-step workflow as follows. Step 4, Assess confidence, weighs freshness × authority × agreement. Step 5, Synthesize, produces a narrative answer with attribution. Step 6, Format, chooses the detail level appropriate to the result count. These come after the results have been deduplicated, clustered and ranked.